Written application answers, a LinkedIn headline and About section, and a resume's bullets and summary can all be improved through the Recruiter BFF plugin for Claude, with the writing kept in the job seeker's own voice. A request like "review my resume" is one of the phrases that calls for this help. The skill that provides it is your-materials.